Rashid teaches special education and volunteered to run AI training for the staff at his school. Looking over the ready-made materials, he assumed he had to present them word for word, even though his colleagues' classrooms differ a lot from one another and the phrasing didn't sound like him.

The AI Fluency for pK-12 Train the Trainer kit from Claude Academy is intended to be adapted. Trainers take its three pieces (the deck, the facilitator guide and the learner workbook) back to their own building and adapt them to their room. The aim is for the trainer to lead colleagues through the 4D Framework in their own voice. Rashid can fit the materials to the people he works with and deliver the workshop the way he naturally speaks.